After years on a MacBook, a product manager is moving to an Ubuntu laptop. He relies on Anthropic's app for Claude every day and wants to know what will feel the same and what will differ once he switches.

Most of it carries over. In the Claude Desktop beta for Linux, announced on June 30, 2026, chat, Claude Cowork, and Claude Code work as they do on macOS and Windows. Anthropic named two exceptions to that parity: Computer Use and dictation. If he depends on either of those on his Mac, he should not count on the Linux beta matching it. For everything else in those three parts of the app, his habits from macOS should transfer. The beta runs on Ubuntu and Debian, on x64 and arm64, so his new laptop's distribution is among those named.